HIPAA status in Claude Managed Agents is set for the product as a whole rather than feature by feature. The status is "Not eligible," and it applies to all Managed Agents sub-features. Memory stores, the beta sub-feature that lets an agent retain information after a session ends, are therefore covered by the same ruling and are not HIPAA eligible.